Once preliminary evidence suggests that a drug is effective, more information on effectiveness and safety is needed to judge its overall benefit-risk relationship and to give physician labeling an adequate basis. Expanded trials, both controlled and uncontrolled, gather it, usually with several hundred to several thousand subjects. Those trials are Phase 3 studies under 21 CFR 312.21 of the Code of Federal Regulations, which FDA-Clinical-Protocol-Template.md in Anthropic's anthropics/healthcare repository quotes in a footnote.